**Our nightly job called `ant apply` and quit, saying it couldn't ask for confirmation. I take it Anthropic's CLI needs a person at the keyboard?**

It doesn't. The `ant` CLI for the Claude API supports scripting and automation, and Claude Code can use it as well. Your job stopped because `ant apply` (CLI 1.30.0 or later), which syncs API resources with files, waits for plan approval. Without a terminal it prints the plan and stops. Pick a flag:

```bash
ant apply --dry-run .   # print the plan only
ant apply --yes .       # apply without confirmation
```

Keep the `.` that names the project directory, since a bare `ant apply --yes` skips files the lockfile doesn't track yet. Also, `--dry-run` exits 0 even when the plan is blocked.